**`claude_computer_use_denied_apps_changed`**

`claude_computer_use_denied_apps_changed` (`ClaudeComputerUseDeniedAppsChanged`) is the Compliance API update for an organization's denied apps list for computer use. While that list is in use, it names the apps on members' computers that Claude cannot ask to use. `current_value` is always set and gives the number of app IDs after the change, with 0 meaning the list was cleared. For `previous_value`, 0 means the organization had no list, and null means the stored list could not be read.